**Briefing: the Papermark plugin for Claude**

*What it is.* Papermark is a plugin in the Claude marketplace, listed at claude.com/marketplace/plugins/papermark. Its listing sums up the purpose in one line: "Manage your data rooms and tracked documents from Claude." Once it is connected, Claude can work with a user's Papermark data room directly.

*Who it is for.* Papermark describes its data room as "the secure workspace where modern deal teams manage the documents that matter most." The listing names four audiences that the product is built for: private equity, finance teams, venture capital and founders.

*What users can ask for.* Requests are made in natural language inside Claude. The listing covers several kinds of work on a data room and its contents:

- building out the structure of a data room
- uploading documents, and uploading new versions of them
- searching across files
- generating secure share links, which can carry expiration dates, NDAs (non-disclosure agreements) and dynamic watermarks

*Security claims.* According to its marketplace listing, Papermark holds two certifications, SOC 2 Type II and ISO 27001. The same listing presents the plugin with the phrase "No context switching. No security compromises." Both the certifications and that phrase are statements that the Papermark listing makes about the product.